**Two surprises with one cause: added requests and unreviewed tools**

A team using the Claude Managed Agents beta on Amazon Bedrock might notice two things. Model requests appear whose purpose is to evaluate a tool call, and a tool that was added to an AgentCore Gateway after the agent was set up runs with no approval. The gateway supplies the agent's MCP tools, and new ones fall under the policy of the MCP toolset. How AWS charges for the evaluation requests is covered under Charges in AWS's guide to Claude Managed Agents. Both effects can follow from the permission policy named `auto`.